`anthropic.Anthropic()` in Python, `new Anthropic()` in TypeScript, `new AnthropicClient()` in C# and `anthropic.NewClient()` in Go each construct an Anthropic SDK client for the Claude API. The quickstart calls all four without arguments. The code holds no key because the SDK finds credentials by itself: it reads the `ANTHROPIC_API_KEY` environment variable, and when that variable is not set, it uses the sign-in created by the `ant` CLI command `ant auth login`.

```python
client = anthropic.Anthropic()
```

```typescript
const client = new Anthropic();
```

```csharp
var client = new AnthropicClient();
```

```go
client := anthropic.NewClient()
```